**Q: How many severity levels does the On-Call Kit's policy template have?**

Three. In Anthropic's On-Call Kit (GitHub repository anthropics/oncall-kit), `templates/ONCALL.md` is the standing on-call policy that a team copies to its repo root, and it lists these severity norms:

- **Page** (any hour), with a definition the team fills in.
- **Business-hours ping**, also defined by the team.
- **Morning log line**, which covers everything else.

Next to the norms is a Deploy windows slot, where the team names how to check whether a deploy is in progress. It can name the `deploys` capability binding, a channel or a calendar. A capability binding is the mapping in `STACK.md` from a generic capability to the tool the team has actually connected.